A music producer names his folders with square brackets, such as `D:\mixes[final]`, and wants a sandboxed batch converter on Windows to read one. He is unsure whether the brackets will be taken literally or as wildcards.

In Anthropic Sandbox Runtime (srt), whose Windows support is alpha, the answer depends on whether the filesystem entry contains `*` or `?`. In an entry with neither, `[` and `]` are simply characters of the name:

```json
{
  "filesystem": {
    "allowRead": ["D:\\mixes[final]"]
  }
}
```

Adding `*` or `?` turns the entry into a pattern, as in `D:\mixes[final]\*.wav`. There the brackets are read as a character class, a set of characters to match, as on the other platforms. The pattern is also expanded beneath a folder that has the brackets in its name, so his real folder is still covered.